**I keep seeing `application` as a Claude user profile type. Do I have to ask for it explicitly?** We run an app whose customers talk to Claude through our interface, and I never set a type in my create call.

**Answer:** You already have it. A user profile on Claude Platform represents one end customer so that Anthropic can attribute that customer's requests. Its type comes from the `access_type` field, and a `POST /v1/user_profiles` request without `access_type` makes an `application` user profile. That is the type for end customers who use your product, which matches the app you describe. An empty `{}` body also omits the field, so it creates an `application` profile as well.